**Q: While auditing our Claude Tag setup, I noticed that every workspace has `"reply_mode": null`. Did our admins forget to fill it in?**

Nobody forgot anything. Reply mode, which controls how Claude takes part in a Slack channel, is stored only on channels, so a workspace's JSON always shows `null` for it.

Trying to fill the gap fails. The Claude Tag API (beta, for Claude Enterprise organizations only) answers `400` when a workspace receives any value other than `null`. It gives the same `400` for a channel that can't store a reply mode. To set a mode, call Update Slack Channel for each channel with a body such as:

```json
{"settings": {"reply_mode": {"type": "mention_only"}}}
```